**Q: What does a reply to a good-fit lead look like in speed-to-lead?**

A: The speed-to-lead skill in Anthropic's Small Business plugin sorts inbound leads into buckets, and its standard reply is the one for the Qualified bucket. That reply stays under 100 words and follows this template:

```
<Greeting per voice profile>

<Answer their specific question.>

<Confirm you can help, in one line.>

<Two or three real calendar slots.>

<Sign-off per voice profile>
```

The greeting and sign-off follow the business owner's voice profile. Between them come the answer to the prospect's specific question, a single line confirming that the business can help, and two or three slots that are really open on the calendar.